The Anthropic SDK and CLI would skip Workload Identity Federation and authenticate with an environment variable's token if that variable were set where they run. This matters in Claude Platform OAuth (beta), where a cURL request checks a customer's link status using the access token of the app's operator service account:

```bash
-H "authorization: Bearer $ANTHROPIC_AUTH_TOKEN"
```

To keep the SDK and CLI on federation, confine that variable, `ANTHROPIC_AUTH_TOKEN`, to wherever you run cURL.